Two colleagues at a robotics lab compare notes. Ahmed's installed plugin, which has no hooks code at all, still loads in Claude Code. Lena's plugin, kept in a dev-mods folder, vanished entirely, skills and all.

Both results come from `allowManagedModsOnly`, an option of the built-in `sec-default` plugin that limits mods to the organization's and the built-in ones. A plugin with no hooks module passes, and so does a module that scans empty. Neither has a hook or a `$`, the only way a module touches anything.

A plugin in a dev-mods folder is refused whole. None of its command hooks, MCP or LSP servers, skills, commands, agents, output styles, themes, monitors, settings or `bin/` takes effect, and the option's line is given as the reason. One exception applies: a monitor armed before a later refusal runs on.